A scan once reported a vulnerability only because the agent had downloaded an older version of a library than the one actually deployed. An engineer reading the transcript spotted the wrong dependency, and the team moved to Docker containers pinned to match production, so the finding and verification agents work on the artifacts an attacker would. The general remedy is to fix image tags, commit SHAs, dependencies and build commands, keep a cached local copy for network-free builds, and use a durable container that many testing loops can load. Anthropic's May 27, 2026 guide "Using LLMs to secure source code" gives both the story and the advice.